On a shared Windows build server, an administrator needs the sandbox's local proxies to listen on a different block of ports. She asks whether editing the settings file is enough.

It is not enough by itself. In the Anthropic Sandbox Runtime (srt), `windows.proxyPortRange` is an inclusive `[low, high]` port range, and the JS proxies bind inside it. The value must match the range passed to `windows-install --proxy-port-range`, whose default is `[60080, 60089]`. The install sets up Windows Filtering Platform (WFP) filters, and the WFP loopback PERMIT, the rule that lets sandboxed commands reach the proxies, covers only that range.

A configuration that matches the default install looks like this:

```json
{ "windows": { "proxyPortRange": [60080, 60089] } }
```

To move the ports, she uses the same new range in both places: the install flag and this setting.